**`email` and `role`: the minimal Create Invite body**

`email` and `role` are the only two fields that a minimal request body for the Claude API's Create Invite endpoint (POST `/v1/organizations/invites`) contains. `email` is the address of the person being invited, and `role` is the role they receive.

```json
{"email": "user@example.com", "role": "user"}
```

A third field, `rbac_group_ids`, is optional and may be omitted. It lists up to 100 RBAC group IDs to assign when the invite is accepted; a non-empty array works only for a Claude Enterprise organization with RBAC groups and needs the `write:rbac_groups` scope.